A pre-flight script at a parking-garage operator checks configuration before its agent server is downgraded. The developer wants it to flag settings related to per-agent tool tokens that would keep an older version from booting.

Those tokens come from workload authorization grants, a beta feature of self-hosted Claude Managed Agents that gets an OAuth access token for each agent. Two grant settings can block startup after a rollback, so the script needs two checks:

| Setting | Blocks startup on |
|---|---|
| `agent_identity.wag` | Release 0.17 or earlier, which lacks grants |
| `client_id` under `agent_identity.wag` | Any release that lacks `client_id` under that setting |

The second check matters because a release can have grants and still lack `client_id`. For a 0.17 or earlier target, leave `agent_identity.wag` unset. For a target that has grants but lacks `client_id`, set `agent_identity.wag` without `client_id`.